**Slice: the population behind every keep or revert**

In a Claude API preserved-thinking migration, the slice is the collection of conversations replayed to measure fixes. Preserved thinking, found on models such as Claude Mythos 5.1 and Claude Haiku 5.5, invalidates `thinking` blocks that follow an edit to previously sent content. A fix to the request code is retained or rolled back according to results across the whole slice. Movement in one conversation, upward or downward, never justifies either choice.